The code-explorer agent is one of three specialized agents in Feature Dev, a plugin in the Claude marketplace for building features through a 7-phase workflow. Its job is to trace execution paths and map architecture layers. It does this to understand the patterns that already exist in the codebase.